At a charity that runs donation campaigns, Aisha handles the reporting. She wants to know which tools a marketing plugin gives Claude for working with data and fields, and whether any of them concern changing fields and not only reading them.

The Funnel plugin, listed in the Claude marketplace for cross-channel marketing analytics, names these data and field tools:

```
prepare_data
query_data
get_dimension_values
search_fields
mutate_fields
apply_field_mutation
```

Two of them, `mutate_fields` and `apply_field_mutation`, refer to mutation in their names, which is the pair Aisha was looking for. Funnel also lists `list_guides` and `search_tools`. The listing gives only names for all eight, with no account of their inputs or behavior. They belong to the 11 Funnel tools, out of 24, whose names lack the `measurement_` prefix.